Imagine a module that still imports `httpx` after its project was upgraded to the `anthropic` Python SDK 1.x, because it calls a service that has nothing to do with the SDK. That match may stay, provided the reason is written down. `Raw*` names and helper calls passing `output_format=Model` can be explained in the same way, while a match with no reason is not acceptable. Such cases surface by re-running the greps for 0.x patterns across the upgraded scope.